Comparable Sector Transactions is a table of precedent deals in S&P Global's IB/M&A tear sheet, included when data permits. The tear-sheet skill in anthropics/financial-services gives it six columns: Date, Target, Acquirer, EV ($M), EV/Rev and EV/EBITDA, where EV is enterprise value. The search uses the company's specific industry, such as "cloud infrastructure software M&A" and not "technology M&A", and also looks for transactions involving any comparable companies the user specified. When the tools lack the data, the sheet states "Comparable transaction data not available from data source." Fabricating precedent multiples is forbidden.